For a pipeline review to use a team's own definitions of each stage and to look like the doc the manager is used to reading, Claude Cowork must be able to see both. Saving files such as `stage-exit-criteria.pdf` and `review-doc-W16.docx` where Cowork reads its inputs accomplishes that: the first sets the standard for hygiene scores and the second supplies the format. That location is the working folder.